For a film-production assistant, the developer built an alert that fires whenever a tool call returns an error. The alert has been silent all week, yet crew members say some location notes the agent wrote are missing.

The alert is watching the wrong place. In a Claude Managed Agents self-hosted sandbox (beta), the notes are a memory store attached with `access: "read_write"`, and the tool call succeeds on the local copy. A conflict arises when the same memory also changed in the store since the previous sync. If the agent changed or deleted that file, the worker (the process that syncs the store) keeps the store's version at the next sync, and the agent's change or deletion is lost.

Nothing tells the agent, and no tool call fails. The only sign is a warning in the worker's log, so the monitoring should cover that log.